A budget owner asks an analyst for "the input tokens" used on Claude last week, and the analyst cannot find a single field with that name. She is reading rows from `GET /v1/organizations/analytics/usage_report`, the Claude API's legacy token usage report for Claude Enterprise organizations, called with a key that has the `read:analytics` scope.

Each row in a bucket's `results` array splits the counts up:

- `uncached_input_tokens`: uncached input tokens processed.
- `cache_read_input_tokens`: input tokens read from the cache.
- `cache_creation`: an object with the input tokens used for cache creation.
- `output_tokens`: output tokens generated.
- `requests`: the number of API requests in the row's scope, which can be null.

For sandbox or code-execution events, `requests` counts execution spans rather than HTTP requests. New integrations should use `GET /v1/organizations/analytics/usage` instead.